A product that routes traffic across all four latest Claude models on an Anthropic-operated platform can count on the full set until at least October 7, 2027, the floor for Claude Haiku 5.5. Claude Fable 5.2 is covered until at least November 9, 2027, and Claude Opus 5.6 and Claude Sonnet 5.6 until at least December 21, 2027. On a partner-operated platform the partner chooses the dates instead. These floors are Anthropic's retirement commitment, stated as "not sooner than" dates.